Nadia's expense action in the email agent demo from `anthropics/claude-agent-sdk-demos` crashes the very first time anyone runs it, since there is no saved data yet. She is also unsure whether to save only the new expense or everything.

The example `add_expense` action in the demo's UI State and Components Specification shows the pattern for updating UI state, the persistent data that components render. It reads the state, substitutes an empty initial object if the result is null, modifies the object and saves the whole of it. In TypeScript:

```typescript
const stateId = 'financial_dashboard';

let state = await context.uiState.get<FinancialDashboardState>(stateId);
if (!state) {
  state = { expenses: [], income: [], categories: {}, monthlyTotals: {} };
}

state.expenses.push(expense);

await context.uiState.set(stateId, state);
```

Here `expense` is the new record built from the action's parameters. The null check removes Nadia's first-run crash, and `set` receives the full `state` object.